**Q: I believe the legal-clinic guide builder suggests specific skills from other plugins for transactional and immigration clinics. Is that so, and which ones?**

It does. The `build-guide` skill in the legal-clinic plugin (anthropics/claude-for-legal) offers examples of cross-plugin checks, meaning other plugins' skills wrapped in supervisor oversight. For a transactional clinic it suggests `commercial-legal:review`, covering NDA triage and vendor review: the student runs the review, and the output is flagged for supervisor review before going to the client. For an immigration clinic it suggests `litigation-legal:chronology`, which builds a timeline from client documents; that timeline is flagged for supervisor review before it feeds a filing.